# Five mistaken assumptions about Python and Java on Claude Platform on AWS

The SDK client for Claude Platform on AWS is in beta. Each belief below is wrong about it.

**"An `externally-managed-environment` error means the package is broken."** That PEP 668 message can appear with Homebrew Python on macOS or any other externally managed Python environment. A virtual environment avoids it:

```bash
python3 -m venv .venv && source .venv/bin/activate
pip install -U "anthropic[aws]"
```

**"A short-term API key is always good for 12 hours."** A short-term key is a bearer token that AWS's token-generator libraries (JavaScript, Python, Java) create from credentials in the standard provider chain. Twelve hours is both the default and the ceiling. A shorter requested duration or an earlier expiry of the AWS credentials cuts it down.

**"The client renews the token."** It does not. In this Python code, `client` holds one token for its whole life:

```python
from token_generator_for_aws_external_anthropic import TokenGenerator
from anthropic import AnthropicAWS

token = TokenGenerator(region="us-west-2").get_token()
client = AnthropicAWS(api_key=token, aws_region="us-west-2")
```

After expiry, the program has to get a fresh token and build another `AnthropicAWS`.

**"One Java dependency is enough."** `AwsBackend`, the Java entry point, needs two artifacts in Gradle or Maven: `com.anthropic:anthropic-java` and `com.anthropic:anthropic-java-aws`, for example at 3.27.0.

**"Java notices `AWS_REGION` by itself."** The Java SDK consults the environment only when the code calls `AwsBackend.fromEnv()`. That call uses the default AWS Region provider chain, which also covers the AWS config file and EC2 instance metadata.